**Returning tool results with thinking on. Do I need to include the thinking blocks, or just `tool_use`?**

Include them, because the Claude API requires it in this case. When your request returns tool results, it must carry all the thinking blocks from the turn that is still in progress. The method is simple: take the `content` array from Claude's response and append it to `messages` as a single assistant message, with nothing altered. Your tool results follow it. Picking out only the `tool_use` block leaves out required blocks, and editing, reordering, or dropping part of a run of thinking blocks gets a 400 error. Passing `content` through intact also preserves any `redacted_thinking` blocks, which have to go back as well.